**Spreadsheets, slides or mail: splitting office usage by app**

Ingrid manages workplace tools at a consultancy where half the teams use Microsoft 365 and half use Google's editors. She wants to know which apps people use Claude in, and an emailed survey drew few replies.

The `product_surface` field on sessions from the Claude Compliance API endpoint `GET /v1/compliance/apps/sessions/local` identifies the app. Claude for Microsoft 365 appears as `office_agents/excel`, `office_agents/powerpoint`, `office_agents/word` or `office_agents/outlook`. The Claude add-ins for Google Docs, Google Sheets and Google Slides appear as `office_agents/google_docs`, `office_agents/google_sheets` or `office_agents/google_slides`.

Some rows may show `office_agents` with no suffix. That value means Claude for Microsoft 365 or one of the Google add-ins, with the app not identified. Ingrid cannot assign those rows to either vendor, so her chart needs a separate category for them.